**I assumed I always had to run `/reload-plugins` by hand after installing a Claude Code plugin. Is that right?**

Usually you don't have to do anything. The short summary printed after an install tells you one of two things. Either the plugin is already active in the current session, or the summary mentions `/reload-plugins`, and Claude Code performs that reload for you.

There is one case that needs you. If the reload warns that your next message would re-read the whole conversation, you can activate the plugin anyway by running:

```
/reload-plugins --force
```

Without that warning, neither command is required from you.